**Update reminders at `high` effort on Claude Sonnet 5.5**

An update reminder is a one-turn note, sent by the harness that runs the agent loop, asking Claude Sonnet 5.5 to say briefly what it is doing and then continue. It is delivered as a turn-scoped system message (in beta). When effort is `high` and the model has a tool for messaging the user, the reminder makes updates more frequent and cuts down the longest silent stretches. Task quality shows no measurable change under those conditions. If the turn remains quiet, stop after two or three reminders.